**follow-up-open-quotes**

follow-up-open-quotes, a skill of the itinovo CRM plugin in the Claude marketplace, finds the quotes in itinovo that are still waiting for an answer. These are quotes sent and not answered, opened, with a change request, expired, or drafts left unsent. For each one it proposes the next step, such as a follow-up task. itinovo is a CRM for travel agencies, tour operators and DMCs.